**Bulk classification through Batches: will a backup model pick up the declined items?**

*I have thousands of support tickets to run through `claude-fable-5-2`. My understanding was that batch requests accept whatever a normal request accepts, so I planned to keep `fallbacks` on each one.*

That assumption fails for this parameter. The Claude Batches API rejects `fallbacks`, so server-side refusal fallbacks can't be used for anything you submit as a batch. Take the parameter out of each request before you submit.

For context, `fallbacks` is the beta option that makes the Claude API repeat a policy-declined Claude Fable 5.2 request on another model inside the same call. It is used on direct calls, such as `client.beta.messages.create` in the TypeScript SDK. Without it, a refused request simply stops, so plan to handle declined tickets in your own code.